**What happens if my message points to a Claude file that has expired?**

*We store file IDs from Files API uploads and reuse them in our Java app. I assumed Claude would just skip a document that had lapsed and answer without it.*

The message fails. A Claude API message that references an expired Files API file does not go through. In the Anthropic Java SDK such a reference is a `DocumentBlockParam` built with `.fileSource(meta.id())`, where `meta` is the `FileMetadata` from the upload. To see when a file expires, read `expiresAt()`, an `Optional` that is empty if no expiry exists. Since `expiresInSeconds` is fixed at upload and can't be changed later, choose a lifetime that covers the whole period you will reuse the ID.